**First time using the Compliance API deletes, and I got a message that Anthropic can't establish where my organization's data is stored. What does that mean for my request?**

Your request deleted nothing, and you should not retry it. The full message is "Anthropic cannot establish where an organization's data is stored, so nothing was deleted." It arrives as a 503 with the error code `organization_data_location_unknown`, and it can come from the project delete or the file delete for the new projects experience.

Most 503s from the Compliance API are transient, but this one always carries `x-should-retry: false`, the header value saying that a retry returns the same response. If you still need the content deleted, contact your Anthropic representative and pass along the `request-id` response header.